**What does a bounded retry loop for repeated `pause_turn` responses look like?**

*My agent uses Claude's server tools and can pause several times in one turn. I want a Python loop with a cap.*

The Messages API returns `pause_turn` when its server-side tool loop reaches the iteration limit. Cap the number of requests, append each paused response, and carry the container ID forward so files survive:

```python
def handle_server_tool_conversation(client, user_query, tools, max_requests=5):
    messages = [{"role": "user", "content": user_query}]
    container_id = None

    for _ in range(max_requests):
        response = client.messages.create(
            model="claude-opus-5-6",
            max_tokens=4096,
            messages=messages,
            tools=tools,
            container=container_id,
        )
        if response.stop_reason != "pause_turn":
            return response
        messages.append({"role": "assistant", "content": response.content})
        if response.container:
            container_id = response.container.id

    return response
```

Any other stop reason returns immediately. If the turn is still paused after `max_requests` requests, the function returns the last response. This loop is for requests without Resumable Messages (beta).